**Briefing: obligations that remain after a protocol is generated**

*For:* clinical researchers, regulatory affairs professionals and protocol writers, the three groups that the Clinical Trial Protocol skill names as its target users.

*Subject:* the disclaimers attached to that skill, which belongs to the Claude for Healthcare plugin in the GitHub repository anthropics/healthcare and generates preliminary protocols for device or drug trials.

**Position stated in the README.** Generated protocols are not medical, legal or regulatory advice. They "do not substitute for professional biostatistician review, FDA Pre-Submission meetings, or legal review."

**Reason given.** The README describes clinical trial protocols as "complex, high-stakes documents requiring expertise across multiple disciplines." On that ground it calls professional consultation essential and names three kinds of professional: clinical trial experts, biostatisticians and regulatory affairs specialists.

**Required before a clinical study proceeds.** Five items are marked as required:

1. Biostatistician review and sample size validation
2. An FDA Pre-Submission meeting
3. Review and approval by an IRB (institutional review board)
4. Engagement of a clinical expert and a regulatory consultant
5. Legal review of the protocol and of the informed consent

**Note on item 2.** The meeting has a different form for each type of intervention. For medical devices it is a Q-Submission. For drugs it is a Pre-IND meeting.

**How the lists relate.** The three things that a generated protocol cannot replace reappear as items 1, 2 and 5 of the required list. Items 3 and 4 add IRB approval and the engagement of clinical and regulatory expertise.